**Does the app reach `downloads.claude.ai`?**

An administrator who needs to know whether Claude Desktop on third-party (3P) can contact its download host can find out from the device's diagnostic report. Generate the report on the affected machine, open the `.zip` file, and find the line for `downloads.claude.ai` in `reachability.txt`. A failed request is marked `✗` at the start of the line, while any answer at all earns `✓`. Downloads can still arrive incomplete on a device that shows `✓`, because the response may have come from a proxy.